A security engineer at a payments company suspects that some people still sit in high-privilege teams in the company's Claude Enterprise (claude.ai) organization months after changing jobs. She has been checking names by hand and wants a repeatable script.

The Admin API's group endpoints support this audit. They exist only for Claude Enterprise organizations and need an Enterprise Admin API key. Group reads require the `read:rbac_groups` scope, and the read-only `read:org_audit` scope also works.

Her script first lists the groups and records each one's `id`, `name`, and `role_ids`, which shows the roles that the group carries. For every group with sensitive roles, it then pages through the members:

```
GET /v1/organizations/rbac_groups/{rbac_group_id}/members
```

Finally, it compares the member emails against the roster from the company's identity provider. Any mismatch is a membership to review.